**Defining a parameter with fixed choices**

Some tool parameters make sense only with a few specific values. Compounding frequency is one: in the demo tool library of "Tool search with embeddings", a Python recipe from the Claude Cookbook, interest compounds daily, monthly, quarterly or annually. The `calculate_compound_interest` definition declares `frequency` as a string and writes those four choices into a list:

```python
{"type": "string", "enum": ["daily", "monthly", "quarterly", "annually"], "description": "Compounding frequency"}
```

The JSON Schema keyword that carries such a list of choices is `enum`.